**Two references for Claude Enterprise MCP tunnels**

The Configuration reference and the Limits and credentials reference split the lookup material for MCP tunnels in Claude Enterprise. Configuration describes the proxy settings and the chart values. Limits and credentials lists credential lifetimes and maximums. An operator who runs the tunnel stack on several clusters or hosts can turn to the first when adjusting how an install is set up, and to the second when checking how long a credential lasts.